While starting a hosted integration that lets Claude read freight tracking data, Devon finds two sample projects that pass messages in different ways. One older sample uses HTTP with SSE, and he's tempted to copy it because it already runs.

The choice he faces is the transport, which is how Claude and an MCP (Model Context Protocol) server exchange MCP messages. For a remote MCP server that Claude will connect to, the transport to use is Streamable HTTP, the one the MCP specification defines for remote servers.

The older sample isn't broken: Claude also supports the legacy HTTP+SSE transport from the 2024-11-05 specification. That transport is being deprecated in favor of Streamable HTTP, though, so Devon should build the new freight server on Streamable HTTP and leave the legacy sample aside.